**Running a mod hook for some events only**

A hook (event handler) in a Claude Code mod often cares about only part of what an event name covers, such as Edit and Write calls among all tool calls. To narrow it, put an object in the second position of the `on` call. Its fields are checked against the event's fields, and a single field that fails to match keeps the hook from running. Claude Code's name for this filter object is a matcher.

```javascript
on('tool.call', { tool: ['Edit', 'Write'] }, async ($, e, next) => {
  return next(e)
})
```